"I found some unexpected text in the lookup results," a water-testing lab's assistant tells a technician, and then it stops. The text was the outcome of `analyze_sample_batch`, a slow job that the app, built on `claude-opus-5-6`, runs as an async tool call. No error was returned.

The logs show the timing. The app sent this late result, the second `tool_result` for a call first answered with `status: "running"`, together with a response whose `stop_reason` was `pause_turn` and whose MCP connector call had no result. The Messages API accepts that. Claude, however, might treat the late result as text in the other tool's output, tell the user, and wait. A pending server tool call carries the same risk.

The correct order has two steps. The paused response goes back with no `user` message after it, and the late result follows the next response that isn't paused.